A research director is splitting a large first report on a company among her team and needs an outline with page budgets. The quality checklist in the initiating-coverage skill, from the equity-research plugin in Anthropic's anthropics/financial-services repository, lays one out for an initiation report:

- Table of Contents on page 2
- Investment Thesis & Risks, 3-5 pages
- Company Overview, 6-12 pages
- Financial Analysis & Projections, 10-15 pages
- Valuation Analysis, 8-12 pages

Two parts are measured in words instead. The Assumptions section takes 2,000-3,000 words and documents all projection assumptions. The Scenario Analysis takes 1,500-2,000 words and gives Bull, Base and Bear parameters for the optimistic, central and pessimistic cases. The appendices must include a Data Sources & References page.